**Which hosts a device must reach to use Microsoft 365 data in Claude Desktop on 3P**

User devices need no egress to Microsoft Graph when Claude reads Outlook, OneDrive, SharePoint or Teams data through the Anthropic-hosted remote Microsoft 365 connector. Calls to `graph.microsoft.com` originate in Anthropic's infrastructure. A device running Claude Desktop on 3P does need two more outbound HTTPS destinations beyond the base egress hosts: one for signing in with Microsoft Entra and one for the connector service. Sign-in goes to `login.microsoftonline.com`, and the service is at `microsoft365.mcp.claude.com`, or at the deployment's own hostname where that differs.